A wind farm operator's developer has to shade a network drawing: which stretch between a technician's laptop and the turbine-status server does the new secure connection to Claude cover?

An MCP tunnel in Claude Enterprise protects traffic between Anthropic and the tunnel stack in your network. Its TLS session runs from Anthropic to your proxy, the component that decrypts requests and forwards them to MCP servers. That middle hop carries the MCP requests and the credentials in them, and it is the only one to shade.

Two hops lie outside the session. Between the member's app and Anthropic, tool arguments and results pass through Anthropic's content delivery network (CDN), which can read them. Between the proxy and the MCP server, an `http://` route leaves traffic unencrypted; an `https://` route encrypts it and needs a CA setting in the proxy settings.